**JSON fields for `/v1/oauth/par`**

`https://auth.claude.com/v1/oauth/par` receives the pushed authorization request, which starts a customer approval in Linked billing (Claude Platform OAuth, beta). The body has twelve fields. The `redirect_uri` must be your registered one, `code_challenge` is made from your PKCE code verifier, and `client_assertion` is a JWT for your app's **Expected audience**. As a Python dictionary:

```python
body = {
    "response_type": "code",
    "client_id": CLIENT_ID,
    "redirect_uri": "https://app.example.com/claude/billing/callback",
    "scope": "billing:attribution",
    "connection_type": "organization_shared",
    "connection_auth_target": "platform",
    "user_profile_id": user_profile_id,
    "state": state,
    "code_challenge": code_challenge,
    "code_challenge_method": "S256",
    "client_assertion_type": "urn:ietf:params:oauth:client-assertion-type:jwt-bearer",
    "client_assertion": client_assertion,
}
```